Which report should a hospital supply distributor build its chargeback tool on? Sales, procurement and warehousing each pay for their own Claude use, part of that work happens in loose chats, and the controller also wants names for the spending that no department owns.

Both needs point to a Usage and Cost Analytics API report that includes chat and session tags, which are labels such as a cost code on chats and on Claude Code and Cowork sessions outside claude.ai projects. They fit when costs go back to departments or clients and some of the work isn't in a project. They also fit when the goal is finding who has usage that isn't assigned to a department. If the distributor wanted to count project tags alone, a report by project tag would be the right choice.

Eligible Claude Enterprise organizations can use these reports in beta (header `analytics-usage-cost-2026-08-24`).